Adaptive thinking, in which the model decides how much to think and effort steers it, appears across five Claude models with two labels. Claude Fable 5.2, Claude Mythos 5.2, Claude Opus 5.6 and Claude Sonnet 5.6 are marked "Adaptive (always on)". Claude Haiku 5.5 is marked "Adaptive" alone. The effort defaults on the Claude API split differently: `high` for Fable 5.2 and Mythos 5.2, and `medium` for Opus 5.6, Sonnet 5.6 and Haiku 5.5.